**The reach of a spend cap versus an empty account**

A spend cap in Claude for Government limits one organization's spending from its billing account, the pool of credit that several organizations may share. When an organization hits its cap, other organizations on the same account are not affected. Running out of balance has a wider reach: a billing account with no balance left stops usage on self-managed tiers in every organization on that account.